**Self-test: diagnosing first requests to Claude in Microsoft Foundry**

Decide what to check in each case, then read the answer.

**Exercise 1.** A developer types an API key into a config file and gets `Invalid API key`. Where can the correct value be found?

*Answer.* In the Foundry portal, open **Build** > **Models**, select the deployment, and go to its **Details** tab. The same check applies to `401 Unauthorized`.

**Exercise 2.** A script uses a Microsoft Entra ID access token fetched at 9:00. At 10:30 it receives `401 Unauthorized`. What is the likely reason?

*Answer.* Entra ID tokens typically expire after 1 hour, so this one has probably lapsed. The request needs a valid, unexpired token.

**Exercise 3.** A new colleague receives `403 Forbidden`. What may be missing?

*Answer.* The Azure account might not have the necessary permissions. It needs a suitable Azure role-based access control (RBAC) role, for example **Cognitive Services User** or **Foundry User**.

**Exercise 4.** The value in `model` is spelled as intended, yet the reply is `Deployment not found`. Name two other causes.

*Answer.* Nobody may have deployed the model yet, or the model or deployment may not be available in that Azure region. `Model not found` has the same possible causes.

**Exercise 5.** A Go service gets `Invalid model parameter`. What are the two steps?

*Answer.* Set `Model` to the deployment name; Go and C# use that capitalized spelling of `model`. Then open the Foundry portal and confirm the deployment exists with a correct configuration.